**Management and other tools in the Ahrefs plugin**

The Ahrefs plugin for Claude lists five management tools on its Claude marketplace page, each prefixed `management-`, plus four further tools outside its Brand Radar and Keywords Explorer groups.

The management tools are:

```
management-projects
management-project-keywords
management-project-competitors
management-keyword-list-keywords
management-locations
```

The four others are:

```
batch-analysis
doc
public-crawler-ips
public-crawler-ip-ranges
```